Claude Science is Anthropic's workbench for rigorous scientific research. Anthropic describes three things that it does: it runs analyses, it searches databases, and it traces steps from data wrangling to publication. The stated aim is to let researchers spend more time on science. Access to Claude Science is included in both Standard and Premium seats on the Claude Team plan for scientists.